An invoicing company calls Claude from backends written in Go, Java, Ruby, C# and PHP. Each service defines a tool that takes a long document body, and on streamed requests nothing of that body appears until Claude has generated all of it. The engineers want the text to arrive progressively in every language.

The Claude API feature for this is eager input streaming, which stops the API from buffering a tool's input before emitting it. In the Go, Java, Ruby, C# and PHP SDKs it is a field on the tool param type. Its spelling follows each language's conventions and takes one of these forms: `EagerInputStreaming`, `.eagerInputStreaming(true)`, `'eagerInputStreaming' => true` or `eager_input_streaming:`.

Ruby services that define tools as `BaseTool` subclasses set it inside the class:

```ruby
tool_options eager_input_streaming: true
```

The field belongs on user-defined tools in streamed requests. It is not valid on server tools such as `web_search`.